facebook-ads-action-plan is one of the skills in the Facebook Ads Optimizer - Automations.app plugin from the Claude marketplace. It takes a Meta Ads audit and turns it into a prioritized action plan that is review-only. The plan it produces carries evidence, decision thresholds, owners and next checks.